**Q: Writing a typed wrapper for MCP server definitions in Claude requests. What does the shape look like, and should `type` be an enum?**

An entry in `mcp_servers` for the MCP connector (beta, Claude Messages API) has four properties, and all four are strings. Mark `type`, `url` and `name` as required and `authorization_token` as optional.

```json
{
  "type": "url",
  "url": "https://example-server.modelcontextprotocol.io/sse",
  "name": "example-mcp",
  "authorization_token": "YOUR_TOKEN"
}
```

If you make `type` an enum, it has a single member for now, since `url` is the only value currently supported. The `url` property is the Model Context Protocol (MCP) server's address and must start with `https://`, `name` uniquely identifies the server, and `authorization_token` carries an OAuth token if the server requires one.